**`idle_prompt` (Claude Code `Notification` hook matcher)**

The `idle_prompt` matcher limits a Claude Code `Notification` hook to one situation: Claude finished responding about 60 seconds ago and you haven't typed anything since. It applies in a terminal session or a background session. A hook is a shell command that Claude Code runs at a set point in its lifecycle, and the matcher selects which notification type triggers it.

```json
{
  "hooks": {
    "Notification": [
      {
        "matcher": "idle_prompt",
        "hooks": [
          { "type": "command", "command": "notify-send 'Claude Code' 'Claude Code needs your attention'" }
        ]
      }
    ]
  }
}
```